**`deleteSpecIdRules` in the tres-cost-basis skill**

`deleteSpecIdRules` is the GraphQL mutation that the tres-cost-basis skill, part of the TRES Finance plugin for Claude Code, uses to remove spec-ID rules. A spec-ID rule names the exact acquisition lot to use when an asset is disposed of, overriding the default strategy such as FIFO. The mutation takes one required argument, `subTransactionId`, of type `ID!`, and returns `success`.

```graphql
mutation DeleteSpecIdRules($subTransactionId: ID!) {
  deleteSpecIdRules(subTransactionId: $subTransactionId) {
    success
  }
}
```